Rafael would like his npm-packaged MCP server to appear publicly as just "weather", and he plans to sign in with his GitHub account when he publishes. A bare name like that does not meet the MCP Registry's rule.

In the MCP Registry, which is in preview, the server's name is the value of the `mcpName` property in the npm package's `package.json`. With GitHub-based authentication, `mcpName` must start with `io.github.my-username/`, with the publisher's GitHub username in place of `my-username`. Rafael keeps his preferred word after the slash:

```json
"mcpName": "io.github.my-username/weather"
```

This registry name is separate from the npm package's own `name`, such as `@my-username/mcp-weather-server`. The `io.github.` prefix rule applies because he chose GitHub-based authentication; the MCP Registry supports other authentication methods too.